**We have one Skill for how our team builds Excel models and another for our slide template. When a task touches both apps, do I need to tell Claude which one to use where?**

No. Skills that you've enabled in your Claude settings apply during cross-app tasks, meaning tasks where Claude moves among the Excel, PowerPoint, Word, and Outlook add-ins for Microsoft 365 in one conversation. Claude uses each Skill in the right app as the workflow progresses. In your case, the modeling-conventions Skill is used while Claude works in Excel, and the slide-template Skill is used when it works in PowerPoint. Make sure both are enabled in your Claude settings and that "Let Claude work across files" is on in each add-in.